Mineral-rights leases by the thousand came with a land-management company's latest acquisition. Its script summarizes them one after another with Claude Opus 5.6 through the Claude API, and the developer suspects a bug because individual requests sit open for so long.

The wait can be normal. A long document with a large number of tokens might require up to a minute for Claude to generate a summary. At a minute each, 2,400 leases handled in sequence would take 40 hours.

For large document collections, the approach is to send API calls to Claude in parallel, so that the summaries are completed in a reasonable timeframe. Parallelism has a ceiling: Anthropic's rate limits determine the maximum number of API calls that can be performed in parallel. The developer should look up those limits first and size the number of simultaneous requests to stay within them.